**Q: I use computer use in Cowork on my Mac. Can Claude save a file into my Homebrew folder, or give a document a hidden name so it stays out of sight?**

No, not on Claude Desktop v2.42304.0 (2026-10-15) or later. That release changed Cowork's computer use on macOS so that it no longer saves files into hidden or protected folders. Homebrew's folders and shell start-up locations were the examples given. The same change covered file names: computer use stopped giving a document a hidden or otherwise protected name. For a task that has to produce a file, pick an ordinary, visible folder and an ordinary name. The change was announced for macOS only.